**Q: Is there an env var version of `--max-turns` for Claude Code? And can I set it to 0 for unlimited?**

The variable is `CLAUDE_CODE_MAX_TURNS`. It caps the number of agentic turns when no explicit limit is passed and is equivalent to passing `--max-turns`. If both are present, the flag wins.

Setting it to `0` won't give you unlimited turns. Claude Code rejects any value that isn't a positive integer at startup, with an error, instead of reading it as "no cap". A valid setting looks like this:

```bash
export CLAUDE_CODE_MAX_TURNS=25
claude
```

With that export in place, adding `--max-turns` to a particular command overrides the 25 for that run.